**Q: Our team spends most of the day in Microsoft Office rather than the Claude app. Am I right that IDC Quanta works through Claude's Office add-ins too?**

That's right. Anthropic's October 28, 2026 article on IDC says that IDC Quanta, IDC's AI-powered technology intelligence platform, works wherever the customer already uses Claude. The places it names are the Claude app on desktop and mobile, Cowork, and the Microsoft Office add-ins. An IDC customer whose work happens in Office can therefore use IDC Quanta through those add-ins, and the same customer can also use it in Cowork or in the Claude app on a computer or a phone.